The self-hosted worker in Claude Managed Agents (beta) has a simple migration path out of a `limited` sandbox: run it on your own infrastructure. Calls that save vault credentials go elsewhere too, to your own machine, CI or servers. From the sandbox, do not archive or delete a vault or a vault credential in order to replace it. If the archive or delete call succeeds, the old vault credential can't be used again, even when the call that saves its replacement fails.